Bash execution in a Claude Code slash command is written inline: an exclamation mark followed by a shell command in backticks. The command may contain an argument placeholder. The `/test-file` example in the plugin-dev plugin's command-development skill (anthropics/claude-plugins-official) passes `$1`, the test file given by the user, to `npm test`, and its frontmatter allows npm and jest through `allowed-tools`:

```markdown
---
description: Run tests for specific file
argument-hint: [test-file]
allowed-tools: Bash(npm:*), Bash(jest:*)
---

Run tests for $1:

Test execution: !`npm test $1`
```